**`BetaAbstractBrowserToolset20260801` and the `execute` exception**

`BetaAbstractBrowserToolset20260801` is the abstract class behind a custom driver for Claude's browser use tool, in beta in the Python and TypeScript SDKs. A subclass overrides the members, or browser actions, that its browser supports, and the SDK sends the rest to the API as disabled. Overriding `execute` alters this. The SDK then counts every member as implemented, so Claude is offered each member that's on by default. Turn off the ones you can't serve with `configs`.